Protected health information (PHI) workloads have an Anthropic arrangement on two cloud offerings where Anthropic is the data processor. Claude Models on Google Cloud (Anthropic managed) has its own documented requirements for that arrangement, and Claude Platform on AWS has its own as well. Checking one platform's requirements does not replace checking the other's. The arrangement is HIPAA readiness, which allows data to be retained under safeguards for PHI and covers only the features marked HIPAA eligible.